**Platform comparison: Personal Finance on web, desktop, iOS, and Android**

Personal Finance in Claude is a US-only beta on Pro, Max, and Ultra plans. It links banks through Plaid, a network that connects apps to banks, and the controls differ by platform.

| Task | Web | Claude Desktop | iOS | Android |
|---|---|---|---|---|
| Where Plaid opens | New window | Default browser | Inside the app | Browser tab |
| Link another bank | "Link another account" at the top of the page | Same as web | Gear icon in the top right, then "Link another account" | Same as iOS |
| Reach the Plaid setting for chats | "+" in the message box, then "Connectors" | Same as web | "+" next to the message box, "Connectors," "Plaid," then "All tools" | Same path, with the label "Set all tools" |

On the web and Claude Desktop, the chat setting is a switch that turns Plaid off or on. The mobile apps offer named choices: "Blocked" turns Plaid off, and "Always allow" turns it back on. "Needs approval" has Claude ask before each read, except in a chat that is set to "Automatically approve." The mobile choice carries over to new chats.

Some rules hold on every platform. The Plaid steps should be finished within 10 minutes, followed by an immediate return to Claude, and transactions can take a few minutes to sync. The maximum is 16 linked banks, and a person at that limit must unlink one bank before linking another.